When a new document format reaches the fund administrator Alter Domus, nobody has to write and maintain a script for it, because handling it is a configuration change. Operations teams adjust classification and extraction themselves, with no code and no wait for engineering, and what one team builds is shared with the others. According to Anthropic's case study, the configurations they own are called Blueprints, which tell the Claude-powered document engine what to extract from each document type and how to validate it.